After a two-week holiday with her laptop switched off, Hana opened `claude agents` and found an old task at the top of the list, marked as a fresh failure. One press of `Enter` pulled a weeks-old conversation into the foreground.

That was how agent view, Claude Code's research-preview screen for background sessions, behaved before v2.1.248. Claude Code v2.1.248 changed the handling for a background session that meets two conditions: it wasn't waiting on the user's input, and it is found dead more than 48 hours after its last activity, such as after the machine was off for days. Such a session began showing as stopped, with the text `ended while the background service was off`, and `Enter` on its row began asking before resuming the saved conversation.

On v2.1.248 or later, Hana gets that question first and decides whether to resume.